`latest` is the one value without a `pluginver_` prefix that the Claude Enterprise Plugins API can accept for `{version}`, and only on endpoints that allow it. `GET /v1/organizations/plugins/{plugin_id}/versions/{version}` takes it, while the `/content` download requires a version ID. Otherwise, a `{version}` missing the prefix returns `400`. A value that has the prefix but is not a version of the plugin named in the path returns `404`.